**Onboarding letter: how our Claude coding agent hears from the application**

Welcome to the team. Our agent runs on `claude-opus-5-6` through the Claude Messages API, and you will soon write code that tells it something in the middle of a session. We do that with mid-conversation system messages: entries with `"role": "system"` appended to `messages`.

Roles carry authority. A `user` turn stands for the end user, and a `system` turn stands for us, the operator. Claude Opus 5.6 acts on instructions from either, but in a conflict the system instruction prevails. Anything that must stay true regardless of what the end user requests goes in the system role.

That includes the state our application observes. When files change on disk, when someone flips the auto-approve setting, when the available tools change, or when the remaining token budget dips under our threshold, we report it as an operator-level fact:

```json
{"role": "system", "content": "utils.py changed on disk since you last read it."}
```

Please don't write such notices into the top-level `system` field. Editing it misses the prompt cache, whereas a message added at the end of the history leaves the cache entry valid and is the only fresh input, with the same operator priority.

One more case will come up. A person may type a follow-up while tools from the previous request are still running. We relay it as a system message after the next tool result, which lets Claude Opus 5.6 absorb it into the ongoing work and not switch to it as a separate request. If you move a workload to Claude Sonnet 5.5 or Claude Haiku 5.5, change that path: put the person's words in a `text` block following the final `tool_result`, inside the same `user` message.